# Steering a live Claude Code session

Configuration prepares Claude Code for a task, but no amount of it replaces a person who watches the work begin. The recommended habit is to follow the first minute of a session closely and to step in the moment Claude heads somewhere you did not intend. Three controls do most of that steering.

**Stopping.** Pressing `Esc` ends Claude's current turn. Everything up to that point is kept, so you can type a redirection and carry on from there. Background subagents, the helpers that Claude delegates work to while the main conversation keeps moving, are a separate case: in the terminal you stop them with their own stop shortcut.

**Going back.** In a local terminal session, `/rewind` opens the rewind menu, and so does pressing `Esc` twice on an empty prompt. From the menu you return the code, the conversation, or both to an earlier prompt. Because a failed attempt can be undone this way, trying the bolder approach first carries little risk. The checkpoints behind the menu have a limit, however. They cover the files that Claude edited with its own file tools in the main conversation, so a file that only a Bash command touched is not restored. Checkpoints work alongside git and do not replace it.

**Starting over.** `/clear` begins again from an empty conversation. The signal to use it is a mistake that survives two corrections. A third correction mostly lengthens a conversation that already holds two failed attempts, which Claude keeps re-reading. Clearing and then writing one new prompt that folds in what those attempts taught you works better almost every time.